To stop a stale MCP app widget from posting to the chat after a newer copy appears, every copy needs a way to learn that it is outdated. Anthropic's `build-mcp-app` skill has each one announce a number, `Date.now() + Math.random()`, over one `BroadcastChannel`. Hearing a larger number means a newer widget exists, so the listener flags itself and takes a body class that fades it to opacity .45 with pointer-events none. The flag also gates outgoing messages through a wrapper named `safeSend`:

```js
let superseded = false;
const seq = Date.now() + Math.random();
const bc = new BroadcastChannel("my-widget");
bc.onmessage = (e) => {
  if (e.data?.seq > seq) {
    superseded = true;
    document.body.classList.add("superseded");
  }
};
bc.postMessage({ seq });

function safeSend(msg) {
  if (!superseded) app.sendMessage(msg);
}
```